Priya took over platform administration at a logistics company last month, and her predecessor left a spreadsheet of the external token issuers that had been set up with the company's Anthropic organization. She suspects that the spreadsheet is out of date and wants the real list from the system itself.

The Claude API has an endpoint for this, List Federation Issuers. A `GET` request to `/v1/organizations/federation_issuers` returns the federation issuers in her organization:

```bash
curl https://api.anthropic.com/v1/organizations/federation_issuers \
    -H 'anthropic-version: 2026-10-21' \
    -H "Authorization: Bearer $TOKEN"
```

Here `$TOKEN` holds an OAuth access token with the `org:admin` scope, since Admin API keys are not accepted. Priya should remember that archived issuers are left out unless she adds `include_archived=true`, and that results come 20 to a page by default.